The deduplication rules in Anthropic's guide "Using LLMs to secure source code" (May 27, 2026) are qualitative rules for a model to apply to vulnerability findings. Four cases count as duplicates: the same root cause worded differently; the same vulnerability reported at multiple call sites; a missing global protection, like an auth check, reported per endpoint; and a cause and its consequence flagged in the same path. Four count as distinct: different vulnerability classes in the same file; different variables reaching different sinks; two independent bugs inside one helper; and the same missing check on two endpoints where each requires its own fix.